**Q: If we enable Claude in Academy, what do our people actually get?**

Turning on Claude in Academy, the organization setting on Team and Enterprise plans, unlocks five Claude features in Claude Academy:

- Ask Claude, for questions about what they're learning
- Chat with Claude, for suggestions on what to learn next
- Visualize, which turns a lesson passage into a diagram
- Quiz me, for testing themselves on a lesson passage
- Knowledge checks, where they chat with Claude and get feedback on their understanding

Two conditions apply. The user needs an eligible seat in your organization, and they have to be signed in to Claude Academy while they use the features.